Growers at a commercial greenhouse want a dashboard line for each thing their agent does: "opened vent 4", "read humidity in bay 2". The developer finds that every action reaches her code as a line of shell text, and she is guessing at its meaning.

Her agent runs on the Claude API with only a bash tool, and the shape of Claude's tool calls decides what the harness (her code that handles those calls) can do with them. A bash call is an opaque command string, the same shape whether it reads a sensor or opens a vent.

A dedicated tool call carries typed arguments specific to one action. With a vent-control tool that takes a vent number and a position, the harness can render the dashboard line directly, and it can intercept, gate or audit the call too.